The `anthropic_beta_bedrock_agents` data source in the Anthropic Terraform provider (public beta) has five arguments, and every one of them is optional. They are `betas`, `created_at_gte`, `created_at_lte`, `include_archived` and `max_items`. A configuration can set any of them or leave them all out. This example sets two and omits the other three:

```hcl
data "anthropic_beta_bedrock_agents" "example" {
  include_archived = true
  max_items        = 20
}
```